One customer of a patent-drafting assistant asked for "every possible variation," and the backend kept continuing Claude Opus 5.6's answer far longer than anyone planned.

With Resumable Messages (beta, header `resumption-2026-10-08`), a single turn can pause many times, and the API bills each request that it serves, retries included. The application should therefore set its own limit for the turn and quit resuming on reaching it, even if an `available` token remains. This Python loop caps the request count at a number the app chose:

```python
messages = [{"role": "user", "content": prompt}]
blocks, settings = [], {"type": "enabled"}

for _ in range(5):  # the app's own limit
    history = messages + ([{"role": "assistant", "content": blocks}] if blocks else [])
    with client.beta.messages.stream(
        model="claude-opus-5-6",
        max_tokens=32768,
        messages=history,
        resumption=settings,
        betas=["resumption-2026-10-08"],
    ) as stream:
        response = stream.get_final_message()
    blocks.extend(response.content)
    resumption = getattr(response.stop_details, "resumption", None)
    if not (resumption and resumption.type == "available"):
        break
    settings = {"type": "enabled", "token": resumption.token}
```